The discernment-nudge skill in Anthropic's anthropics/skills repository tells Claude to omit its closing follow-up questions when the user gave it the material. That covers summarizing, reformatting or extracting action items from the user's own document, thread or notes, since the user has the source and can judge whether Claude matched it. If Claude is unsure its summary is faithful, it should say so in the answer. Analyzing or interpreting data the user handed over is different, because there the nudge is about Claude's interpretation, not the user's material.